**Q: We have Chat, Cowork, and Code all switched off for some Claude for Government members, and Claude Desktop home is on Separate settings. They always still had Cowork. What changed?**

Claude for Government release 2026.11.05.1 made a breaking change for that case: **Chat in Claude Desktop**, **Cowork in Claude Desktop**, and **Code in Claude Desktop** all off, with no **Claude Desktop home** chosen. **Separate settings** counts as no choice. Claude Desktop 1.52386.0 or later kept Cowork on for these members until November 9, 2026, 00:00 UTC (November 8, 7 PM Eastern). From then they may be asked to restart, after which the app has nothing to open for them. Claude Desktop versions earlier than 1.52386.0 keep Cowork on.